Deleting and archiving differ in what they leave behind for a vault or credential in Claude Managed Agents (beta). A vault is the set of credentials tied to one end user. Delete is a hard delete, and the record is not retained afterward. Archive purges the secret material but does not erase the record: an archived vault's records are retained for auditing, and an archived credential's key stays visible. Use archive if you need an audit trail.